**Q: An old blog trick for classification: force a fake `record_label` tool and read its arguments as JSON. Still the way to go on Claude Opus 5.6?**

That trick no longer runs on Claude Opus 5.6. It depends on `tool_choice` `{"type": "tool", "name": "record_label"}`, and Opus 5.6 answers forced tool use with a 400. Claude Sonnet 5.6 does the same, along with Opus 5.5, Sonnet 5.5, Fable 5.1 and 5.2, and Mythos 5.1 and 5.2.

When the forced call existed only to extract JSON, the replacement is structured outputs, which you configure through `output_config.format` in the request. The placeholder tool and the forced `tool_choice` can both go. If `record_label` were a real tool that your code executes, the route would instead be `tool_choice` `auto`, a prompt that names the tool, and a retry when no call arrives.